The `rbac_group_default` endpoint of the beta Claude Code Managed Settings API holds the default Claude Code managed settings, which go to members of no RBAC Group in `rbac_group_order` in `rbac_groups` mode.

```
GET  /v1/organizations/claude_code/managed_settings/rbac_group_default
POST /v1/organizations/claude_code/managed_settings/rbac_group_default
```

`GET` retrieves the default settings. `POST` sets or replaces them, and it clears them when given `null`.